**Where the markers go in a recipe assistant's Claude request (Python SDK)**

A recipe assistant has a search tool, fixed house rules, a cookbook and a running chat, and each part should be cached as its own segment. The last tool gets the first marker (tools cache), the rules get the second (reusable instructions cache), the cookbook gets the third (RAG context cache, for retrieved reference text), and the final user message gets the fourth (conversation history cache). No breakpoints are left after that. Each marker is a `cache_control` field of Claude prompt caching.

```python
client = anthropic.Anthropic()
marker = {"type": "ephemeral"}

response = client.messages.create(
    model="claude-opus-5-6",
    max_tokens=1024,
    tools=[
        {
            "name": "search_recipes",
            "description": "Search the cookbook",
            "input_schema": {
                "type": "object",
                "properties": {"query": {"type": "string"}},
                "required": ["query"],
            },
            "cache_control": marker,
        }
    ],
    system=[
        {"type": "text", "text": "House rules...", "cache_control": marker},
        {"type": "text", "text": "Cookbook text...", "cache_control": marker},
    ],
    messages=[
        {
            "role": "user",
            "content": [
                {"type": "text", "text": "Any lentil dishes?", "cache_control": marker}
            ],
        }
    ],
)
```